The Contact Signals guide in the partner-built Common Room plugin lists a recent job change to a new company as one of its job/professional signals. It gives the move two readings: there is a warm intro opportunity at the contact's new company, and the relationship may shift at the old one. The guide is a reference file of the plugin's contact-research skill in Anthropic's knowledge-work-plugins GitHub repository.